**Worked example: reading four `session.status_idle` events from a Managed Agents session**

A developer runs a coding agent on Managed Agents and logs the event that closes each turn. Safety classifiers check a response while it streams and can stop it for a possible policy violation, which is called a streaming refusal. In Managed Agents, these refusals are in beta for all models on the Claude API and on Claude Platform on AWS. A refused turn ends, the session goes idle, and `session.status_idle` appears in the session's stream.

The rule for reading that event is to count the turn as refused when `stop_reason.type` or `stop_details.type` equals `"refusal"`. One match is enough.

| Turn | `stop_reason.type` | `stop_details` | Verdict under the rule |
| --- | --- | --- | --- |
| 1 | `"refusal"` | `type` is `"refusal"` | Refused |
| 2 | `"end_turn"` | `type` is `"refusal"` | Refused |
| 3 | `"refusal"` | `null` | Refused |
| 4 | `"end_turn"` | `null` | Not flagged |

Turn 1 is the easy case, since both fields agree.

Turn 2 looks like an ordinary finish to anyone who reads the stop reason and nothing else. A refused turn can report `"end_turn"` there, and only the details object reveals what happened.

Turn 3 is the mirror image. Every turn that wasn't refused has `null` for `stop_details`, but a refused turn can have `null` as well. The empty details settle nothing, and the stop reason supplies the verdict.

Turn 4 has no field that says `"refusal"`, so the rule leaves it unflagged.

A log filter built on `stop_reason.type` alone would have reported turns 1 and 3. One built on `stop_details.type` alone would have reported turns 1 and 2. Reading both fields finds all three.